`groupings` in an Addepar query may carry a tax-lot value only when the live tool schema actually documents one, according to the portfolio-rebalance-review skill in Anthropic's Claude for Financial Advisors plugin. The skill's reason is that cost basis and lot-level fields are not confirmed to exist on every Addepar deployment. If the schema lacks support, or the returned columns don't include cost basis, Claude is to say so explicitly rather than present fabricated lot data.